To find out whether a saved finance request behaves like the conversation it came from, produce a second draft from identical inputs and set it beside the first. In Claude, that means opening a fresh chat in the same project and running the saved skill with its slash command, for example `/variance-commentary`, on the same month and cost center. Regular use follows: after the next close, put the new export in the project and invoke the skill once more.